**Two streaming oddities, two different fixes**

A football recap app streams match summaries with the Anthropic Python SDK and records prompts and responses in its OpenTelemetry traces:

```python
client = Anthropic(open_telemetry={"traces": {"content_mode": "content"}})
```

Its bug tracker holds two reports. Some `anthropic.messages.create` spans never finish, and others finish without the summary text.

The first comes from abandoned streams. A stream's span ends only when your code has read the whole stream or closed it, so close any stream that you stop reading early, such as when a fan leaves the page.

The second comes from how the stream is read. In content mode, the setting shown above, the span includes the model response only when you read with `messages.stream()` or your language's equivalent, for example `Messages.NewStreaming()` in Go or `messages().createStreaming()` in Java.